Before the Claude Console takes payment details from a new organization, you are asked for more information on two subjects: the organization itself and the use case it has in mind. Payment details and funding the account come after that information is filled out. These steps together are how an organization adds usage credits, the balance needed for the Claude API and Workbench.